A product manager at a gardening supplier has a stack of planting guides and wants a chatbot that shows which guide backs each piece of advice. She asks her developer what they would actually have to do to get those references.

With Anthropic's Citations feature, announced on June 23, 2025, there are two steps on their side. They add the guides as source documents to the context window, the material the model is given to work from, and then they query the model. Claude automatically cites the claims in its output that are inferred from those documents. Anthropic presents this as replacing the complex prompts that developers previously wrote to request source information. At announcement, Citations was available for the new Claude 3.5 Sonnet and Claude 3.5 Haiku.